**I registered an MCP connector while setting up Claude Tag, then removed it from Claude Tag. Why does it still show up in our organization's admin settings?**

What you're seeing is the library entry. Claude Tag's **MCP Connector** credential type connects Claude to a connector from your organization's connector library. When you register a new one from that form with **Add custom connector…**, it isn't added only to Claude Tag. It also joins the library on the **Connectors** page at `claude.ai/admin-settings/connectors`.

Removing the Claude Tag connector afterward leaves the library entry in place, which is why it still appears on that page.